A release manager for a banking app remembers that someone started a round of hand testing against staging last week, but not what it was called. She wants to find it and then see how far it has progressed overall.

TestDino's manual-run tools split this into two calls, and the testdino-manual-runs skill in the TestDino plugin assigns each its role. The first, `list_manual_runs`, is for discovery: it finds runs by name, state, release, environment or tags, so the environment alone gives her a way to search. The second, `get_manual_run`, inspects a single run and shows its metadata and rollup stats, the summary figures for the run as a whole.

If the search turns up `RUN-12`, that counter-style ID can be passed as the `runId` to `get_manual_run`, since `runId` accepts either an internal ID or that form.